**Where Linked billing happens: Anthropic's pages versus the developer's product**

Much of Linked billing takes place outside the app that a developer builds. Under this Claude Platform OAuth feature, a customer's Claude organization pays, at its own rates, for the usage that an app bills to it. Three customer decisions are made on Anthropic's pages and never in the developer's product: approving the app, setting a spend cap (a monthly US dollar limit on what the app can bill that customer), and unlinking the app.

Approval happens on `auth.claude.com`. That page works with whichever Claude account the browser is signed in to, and the organizations it offers are only the ones that belong to that account. Later changes happen on the customer's Linked platforms page, https://platform.claude.com/keys/linked-platforms, where the cap can be changed and the app unlinked.

Anthropic also writes to the customer directly. Members of the customer organization who hold the Admin or Billing role get an email at each of these moments:

- the connection is made
- the customer unlinks the app
- spend reaches 80 percent of the app's cap

Suppose Northwind links a transcription app with a cap of $500. Northwind's Admin and Billing members hear from Anthropic when the link is created and again when spend reaches $400. If Northwind then wants more room, it raises the cap on Linked platforms, not in the transcription app's settings.

All of this is subject to change. Claude Platform OAuth, Linked billing included, is a Beta Service, meaning prerelease software provided under the developer's agreement with Anthropic, such as the Commercial Terms of Service, and the Service Specific Terms. Endpoints, parameters, and behavior can change during the beta, and the service might not be suitable for production use.